`role: "system"` messages placed in `messages[]` and `<system-reminder>` blocks written into a user turn are two ways to deliver an operator instruction partway through a Claude API conversation. For prompt caching they are equivalent. Security separates them. The system role is an operator channel that cannot be spoofed, whereas a reminder block is only text in user content, and text in user or tool content can be forged by anything that writes to user-visible input. Where the model and platform support it, the system role is the prompt-injection-safe option.